Asking Claude a question without switching windows takes a keyboard shortcut or a click once the Claude desktop app is installed. Mac users tap Option twice, while Windows and Linux (beta) users press a shortcut that they choose in Settings. Clicking works too: the Claude icon sits in the Mac menu bar or the Windows system tray, and a Settings option named Menu bar or System tray switches it on or off. The small window that appears over the current app is called quick entry.